**Regex tool search isn't finding my `Get_Weather` tool. I suspect the capital letters. Should I rename everything to lowercase?**

Renaming for case won't help, because matching in the Claude API's regex variant (`tool_search_tool_regex_20251119`) is case-insensitive. A tool gets missed when the pattern matches none of the four searched fields: the tool's name, its description, its argument names and its argument descriptions.

Review all four fields first. Then take the pattern from `input.pattern` in Claude's `server_tool_use` block and test it locally in Python, since the variant uses Python `re.search()` patterns:

```python
import re
re.search(r"your_pattern", "tool_name", re.IGNORECASE)
```

Substitute the real pattern and tool name, then repeat the check with the description and argument text to see whether any field matches.